# baton-task and baton-plan compared

The Baton plugin, available in the Claude marketplace, gives long-running work a persistent memory: tasks, decisions and next steps carry over from one Claude Code session to another. Baton stores each task as a folder with a logbook. Two of its skills, baton-task and baton-plan, tell Claude what to do at the beginning of a piece of work.

| | baton-task | baton-plan |
|---|---|---|
| Situation | A conversation has become a task or a decision | A large or multi-direction task is starting |
| What comes first | Forming the task, before researching or acting on it | Setting the goal |
| Main activity | Reading back what was already done and decided | Running up to two parallel research rounds from several angles |
| What is written or kept | The goal and a checkable criterion | Facts with sources, kept apart from open questions, as the plan is built |

Both skills deal with the goal ahead of research. They differ in what surrounds it. Under baton-task, Claude is told to notice the moment when a discussion has turned into a task or a decision, to look back at earlier work and choices, and to write the goal down together with a criterion that can be checked. Under baton-plan, Claude is told to fix the goal and then investigate from more than one angle, with a ceiling of two parallel rounds, and to keep sourced facts and open questions separate.